# How to set up Code Review on GitHub Enterprise Cloud with data residency

Code Review for Claude Code examines GitHub pull requests with multiple agents working in parallel and posts verified findings on the affected lines. It supports GitHub Enterprise Cloud with data residency, the GitHub product whose hostnames use .ghe.com.

**Before you start.** Your Claude organization must be on a Team or Enterprise plan and must not have zero data retention enabled. Usage is billed separately through usage credits and does not count against the plan's included usage.

1. **Identify the product.** A .ghe.com hostname means GitHub Enterprise Cloud with data residency. This is not the same product as self-hosted GitHub Enterprise Server (GHES), even though the names resemble each other.
2. **Give the task to an Owner.** An Owner of the Claude organization performs this setup. On Enterprise plans, Code Review is not currently offered as a capability that can be added to a custom role, so creating a role for this purpose is not an option at this time.
3. **Follow the GitHub Enterprise Server admin setup.** Although the two products differ, the data residency product borrows the GHES admin setup.
4. **Enter the `ghe.com` hostname.** The Owner supplies the organization's `ghe.com` hostname in that setup.

**A related tool for individual developers.** The steps above connect reviews to pull requests for the organization. A developer who wants feedback earlier can look in the Claude Code plugin marketplace, which includes a code-review plugin. That plugin runs reviews on demand, locally, before any code is pushed.